**First draft or update: the two paths of the investigation-memo skill**

The investigation-memo skill in the Employment Counsel plugin (`employment-legal`, part of Anthropic's claude-for-legal repository on GitHub) handles a privileged investigation memo at two stages. The stages share a command but differ in when they apply and in what Claude is told to do.

| | First draft | Update |
|---|---|---|
| When to use it | The investigation is far enough along to write the first memo cut | New data has been added and the existing draft needs updating |
| What Claude is told to surface | A warning if high-priority sources are still open on the checklist | What changed, shown before the memo is rewritten |

Both paths start from one invocation, with the matter name as its argument:

```
/employment-legal:investigation-memo [matter name]
```

The skill's own examples list this line twice, and the second carries the note "(updates existing memo if one exists)".

Consider employment counsel handling one matter over time. Once the investigation has progressed enough to write up, counsel runs the command with the matter name. No memo exists yet, so this is a first draft, and if any high-priority source remains open on the checklist, Claude is instructed to say so. Later, more data is added and the draft falls behind. Counsel types the identical command again. This time a memo exists, so the skill follows the update path, in which Claude is to present the changes first and rewrite afterward.